**Renewal got refused with a comment message. Would switching the value get it through, or did the attempt at least extend the date?**

Neither. On the Security posture page in claude.ai, a refusal over a hidden or unloaded comment is the same whether you select another value or renew with the value that is already there. The page does not treat a renewal as a lighter kind of save.

The refused attempt also changes nothing. The attestation stays as it was, and if it has an end date, a refused renewal does not move that date. The attestation ends when the original date arrives, so plan around the date it had before you tried.